The Helm form of **Run setup**, in the replacement of a setup-created certificate authority on a Claude Enterprise MCP tunnel, is an upgrade at the chart version and digest you recorded, with no further edit. A rollout check follows it. Replace `mcp-tunnel` if your install has another name.

```bash
helm upgrade mcp-tunnel \
  oci://us-docker.pkg.dev/anthropic-public-registry/charts/tunnel:<chart-version>@<chart-digest> \
  -n mcp-tunnel \
  -f values.yaml &&
  kubectl -n mcp-tunnel rollout status deployment/mcp-tunnel
```

Argo CD users don't run this command and start a manual sync in its place.